A festival coordinator, Hannah, has two chores before the new season opens. The automation she finished for this year's volunteer sign-ups has to be released, and last year's version has to be withdrawn. She wonders whether she can handle both while chatting with Claude.

Both automations are n8n workflows, and the n8n plugin for Claude includes a matching pair of tools. `publish_workflow` publishes an n8n workflow, and `unpublish_workflow` unpublishes one. Hannah's new sign-up workflow calls for `publish_workflow`, while last year's calls for `unpublish_workflow`. The plugin works for this because it lets a user talk to their n8n instance directly from Claude, including managing resources such as workflows. It is listed in the Claude marketplace at claude.com/marketplace/plugins/n8n, where both tools appear in the tool list alongside `search_workflows`, which searches for workflows.